# Specification: a shared failure log for Python and TypeScript services using Claude

Two services, one per Claude SDK, write failures to the same table.

**Columns for error responses.** Claude API errors are always JSON with a top-level `error` object containing `type` and `message`, plus a `request_id` for tracking and debugging. Each gets a column. `type` is stored as free text, because the API versioning policy lets values expand and new types appear.

**A nullable code column.** Some errors carry `error.details.error_code`, which singles out one cause when a `type` covers several. The codes are listed under `ErrorDetails` in the API reference, and the set can grow. Rows with an empty or unrecognized code are routed by `type` or HTTP status.

**The 429 rule.** Rate limits and the monthly spend cap share the 429 `rate_limit_error`. On the Messages API, the spend-cap body includes:

```json
"details": { "error_code": "enforced_spend_limit_reached" }
```

An empty code does not rule out the cap for other APIs, such as Claude Managed Agents, which don't add it. Only `message` differs there, and no rule should match on it. Retries after a 429 stay limited, because a spend-cap 429 fails until access resumes.

**Categories by exception class,** checked from top to bottom:

| Category | Python | TypeScript |
| --- | --- | --- |
| Client timeout (SDK stopped waiting) | `APITimeoutError` | `APIConnectionTimeoutError` |
| Connection failure before a response | `APIConnectionError` | `APIConnectionError` |
| Error response or stream error event | `APIStatusError` | `APIError` |

`APIConnectionError` includes client timeouts in both languages. TypeScript's `APIError` also catches the first two rows, though not a dropped stream. For a status without its own class, such as 402, Python compares `status_code` on `APIStatusError`, and TypeScript compares `status` on `APIError`.